Sam scripts developer workstations and is about to add a sleep-and-retry loop around Claude Code background sessions, since they sometimes stall during updates.

Claude Code already retries on npm installations. When it can't run its own binary to start the background service (the process hosting background sessions), it waits for the reinstall to finish and tries again without being asked. The wait lasts up to ten seconds, and up to two minutes while an npm install of Claude Code is visibly still running on the machine. The longer wait covers another Claude Code process downloading an update. Before v2.1.257 the wait always stopped at ten seconds, and before v2.1.246 there was none.

If the install outlasts the wait, the failure names the update, and Sam retries after it finishes:

```text
Claude Code is being updated by npm on this machine (still not runnable after 2 min, EACCES) — try again when the update finishes
```